**We're on Claude Platform on AWS. How does the Create Workspace request differ from the one that uses an Anthropic API key?**

The host and the authentication differ. You post the JSON body to the regional `aws-external-anthropic` host, sign the request with curl's `--aws-sigv4` and `--user` options, and add the `x-amz-security-token` and `anthropic-workspace-id` headers:

```bash
curl https://aws-external-anthropic.$AWS_REGION.api.aws/v1/organizations/workspaces \
    -H 'Content-Type: application/json' \
    -H 'anthropic-version: 2026-10-21' \
    --aws-sigv4 "aws:amz:$AWS_REGION:aws-external-anthropic" \
    --user "$AWS_ACCESS_KEY_ID:$AWS_SECRET_ACCESS_KEY" \
    -H "x-amz-security-token: $AWS_SESSION_TOKEN" \
    -H "anthropic-workspace-id: $ANTHROPIC_AWS_WORKSPACE_ID" \
    -d '{"name": "Workspace Name"}'
```

The path is still `/v1/organizations/workspaces`, and `name` is the only required body field. If you add `external_key_id` on this platform, the value for an AWS KMS key is the key's ARN.